Priya, an IT generalist at a furniture maker, was asked to hook Claude up to the company's Jira so it can file tickets from Slack. She opens the settings and finds nowhere to enter a credential.

Two conditions govern this in Claude Tag. First, adding connectors (Claude's own credentials for outside tools) and bundles requires either the **Owner** role or the **Claude Tag Admin** permission in the Claude organization. Second, both are managed in **Organization settings > Claude Tag**, at https://claude.ai/admin-settings/claude-tag, under **Claude's access**, and that area appears only once the **Enable Claude Tag in Slack** switch is on. Priya should confirm that she holds the role or the permission, then check the switch. With both in place, **Claude's access** shows up and she can add Jira there.